**My company is switching us from Claude Enterprise to Claude Desktop on its cloud provider. I use Claude on my phone and in a browser all the time, and I share chats with teammates. Can I keep doing that?**

Those habits won't carry over. Claude Desktop on 3P, meaning Claude Desktop on a third-party provider, runs only in the desktop app. It has no mobile app and no claude.ai web app. The desktop app is available on macOS and Windows, and Linux is in beta. Sharing is also unavailable: users of Claude Desktop on 3P can't share chats or projects with each other.